**Tool set specialization: three signals**

Tool set specialization means dividing tools among agents with focused toolsets. Anthropic's article "Building multi-agent systems: When and how to use them" (January 23, 2026) lists three signals that it would help. The first is quantity: an agent with too many tools, often 20+, struggles to select the appropriate one. The second is domain confusion, when tools span unrelated domains such as database operations, API calls and file system operations. The third is degraded performance, when adding new tools makes existing tasks worse, suggesting the agent has reached its capacity for tool management.